# Administrator checklist for Claude Code 2.1.295

This checklist gathers items from the Claude Code 2.1.295 changelog that involve permissions, sign-in and defaults.

- [ ] **Grant `bedrock:CountTokens` if a Claude apps gateway runs on Amazon Bedrock.** The gateway, which passes Claude Code's model requests to upstream providers, switched to AWS's CountTokens API for token counts and stopped relying on a one-token model request. Those counts feed `/context` and large file reads, and the permission is needed to use the API.

- [ ] **Tell users on unmanaged machines how to reach the gateway.** Where a machine has no managed settings, users can place `forceLoginMethod: "gateway"` and `forceLoginGatewayUrl` in their own user settings, which makes `/login` open on that gateway.

- [ ] **Decide on the protocol version for claude.ai connectors.** On installs that fetch no flags, these connectors negotiate Model Context Protocol (MCP) version 2026-07-28 by default. Setting `MCP_PROTOCOL_NEGOTIATION=legacy` opts out.

- [ ] **Read the confirmation before adding a channel manager in Claude Tag.** Claude Tag is Claude working in Slack. Its admin settings now ask for confirmation before adding a channel manager moves that member to Custom roles, a move that can remove the member's other access.

- [ ] **Note the longer window for Claude Tag settings cards.** The settings confirmation cards that Claude posts in a Slack channel stay open for 30 minutes, up from 10.